Ben, a backend developer, turns on a Rust helper plugin for his claude.ai account. It ships skills, agents, hooks, an MCP server and an LSP server for language support. He has seen plugins checked into repositories lose some of their parts, so he plans to install a second copy from a marketplace to get everything in his terminal.

He doesn't need to. In Claude Code terminal sessions, a plugin synced from claude.ai, shown as `<name>@synced`, loads all of its skills, agents, hooks, MCP servers, and LSP servers. It gets the same trust as a marketplace plugin Ben installed himself.

Two conditions apply in the terminal: he must sign in with his claude.ai account, and syncing requires Claude Code v2.1.273 or later. For Cowork, the components that load are listed separately in a component support table on claude.com.